Lena's onboarding script grants bots access to workspaces, and its error handler treats every 403 alike by printing "check your token". One run fails with a 403, and the message tells her nothing about what happened.

Her handler should read the response body. The Claude API's beta Add Workspace To Service Account endpoint, `POST /v1/organizations/service_accounts/{service_account_id}/workspaces`, can return the general HTTP errors that any method can return. It also has one specific code: `sandbox_egress_restricted`, sent with HTTP status 403. That string is the value of `error.details.error_code` in the response body.

She can add a branch that runs on status 403, reads `error.details.error_code`, and logs `sandbox_egress_restricted` by name when it appears, leaving the generic message for other failures.